**If my app tells Claude one thing and the person chatting tells it the opposite, who wins? Does it matter which role I use?**

The role decides it. On models that support mid-conversation system messages, such as `claude-opus-5-6`, Claude reads a `user` message as the end user speaking and a `system` message as you, the operator of the application. In a conflict, the system instruction has precedence.

Instructions in user turns are still followed, but they carry end-user priority. For a fact or constraint that has to hold even when the user requests something else, append a `{"role": "system"}` message to `messages` in the Messages API. You get operator-level priority and avoid the prompt cache miss that comes from editing the top-level `system` field.